Ravi, a site reliability engineer, opens most sessions in Claude Code by typing "keep it short, no intro, no recap." The rest of his on-call rotation types some version of the same request.

An output style in a Claude Code plugin captures that preference once. Output styles change how Claude formats and phrases its replies, and each is saved as `output-styles/<name>.md`. Ravi adds `output-styles/terse.md` to the team's plugin:

```markdown
---
name: terse
description: Answer in as few words as possible
keep-coding-instructions: true
---

Keep every reply short. Skip preambles and summaries.
```

The frontmatter carries `name`, `description` and `keep-coding-instructions: true`, and the text below it states how replies should read. In a plugin called `my-plugin`, the style appears in `/output-style` as `my-plugin:terse`, which is the name his teammates look for.